A floor plan that could only be read poorly never becomes a saved layout in Anthropic's claude-for-manufacturing plugin. The contract `floor-layout.md` grades the reading of a drawing on three levels, `clean`, `partial` and `poor`, and it rules out saving the last of these. The grade is stored at the top of the site's floor layout, in the required header line named `Read`.